**Can the below-floor alert replace the runner poll alerts?**

*Now that `ClaudeRunnersBelowFloor` tells me when Claude Code runners are lost, I'm planning to drop the poll rules to cut noise. Fine?*

Keep them. `ClaudeRunnersBelowFloor`, the fixed-fleet Prometheus alert in Claude Code self-hosted environments (public beta, Team and Enterprise plans), counts runners that are registered and scraped, and a runner that can't poll still counts toward the floor. Two sample alerts catch that case and should stay loaded next to it:

```yaml
- alert: ClaudeRunnerPollStale
  expr: claude_code_self_hosted_runner_last_poll_age_seconds > 60
  for: 2m
- alert: ClaudeRunnerPollErrors
  expr: sum by (pod) (rate(claude_code_self_hosted_runner_poll_errors_total[5m])) > 0
  for: 2m
```

The first warns when a runner hasn't polled in over 60 seconds, and the second warns when its PollWork calls fail.